Dynamic workflows are a capability of Claude Managed Agents that Anthropic announced on October 9, 2026, as a beta feature meant for large jobs. They let an agent take on work that comes in many pieces. Anthropic's example of such a job is a review of hundreds of documents, which the agent can handle by sending out many agents and merging their results.